**Q: To reproduce Anthropic's Terminal-Bench 3 setup on Claude Managed Agents, can I just switch on the platform's own tools and go?**

That would not match what was run. For the evaluation of August 27 to 28, 2026, Anthropic swapped out the built-in tools of Claude Managed Agents and gave the agent two custom tools instead: a shell and a file editor. The evaluation harness executed both of them inside the container belonging to each task.

Apart from that substitution, the configuration used the defaults that external accounts get on the platform. Each model ran the benchmark twice, at `high` effort. A faithful reproduction therefore needs a harness that hosts those two tools per task container, the same effort level, and two runs per model.